Suppose a service calls the Claude API with a legacy workspace key, the old Developer API key type that is linked to no account, and the service runs as a workload with an identity provider. That workload can stop holding a long-lived key altogether. The method that makes this possible on Claude Platform is Workload Identity Federation, and it is what such a workload should move to. Developer API keys remain suited to tools that need one and to servers where no identity provider is available.